**Worked example: a sealed experiment with the MethodSeal plugin**

This example follows one operator, the person making requests, through a session with MethodSeal, a plugin from the Claude marketplace. It uses both of the parts the plugin includes: "experiment", a hashed/sealed experiment workflow framework, and a PreToolUse hook, meaning a hook that runs before a tool call.

*Step 1: opening the work.* The operator asks to "design an experiment". That phrase is one of the requests for which the description of "experiment" says to auto-invoke it. Asking to "start an experiment" is on the same list.

*Step 2: fixing the plan.* The operator asks to "pre-register" and sets down the methodology, then asks to "seal the pre-reg". Both phrases are also listed triggers. After the methodology is hash-sealed, its files are frozen.

*Step 3: running it.* A request to "run the eval/ablation" is another trigger named in the description, so it too calls for "experiment". The description's list of requests continues beyond these five.

*Step 4: a change of mind.* Partway through, the operator wants to alter one of the frozen files. If nothing has been logged, the pre-tool-use hook blocks the edit. MethodSeal's rule is that any edit to frozen files is blocked unless the change is logged in the open first, so the operator has to log the change and only then make it.